**Q: A coworker insists I must wipe `docker-compose.yaml` when we retire our Claude MCP tunnel because it's "full of credentials." Is he right?**

He is mistaken. In a Docker Compose deployment of an MCP tunnel on Claude Platform (research preview), neither `docker-compose.yaml` nor the `config/` directory contains secrets. What you do with them at decommissioning is your choice: keep them if you plan to provision a tunnel again, or delete them if you don't.

The sensitive material is elsewhere. Private keys and certificates are in `data/`, which you remove with `sudo rm -rf data`. The tunnel token is at `data/tunnel-token` in the programmatic flow, or in your shell environment in the manual flow.